To a supervisor at 6am, a crashed run, stale data and silence are indistinguishable, since each leaves nothing to look at. That observation in the scheduling document of Anthropic's Claude for Manufacturing plugin is why its morning report treats an export that failed to arrive overnight as a finding to report and not as an exception. The run finishes anyway, and the missing export is flagged at the top.